**Q: I'm a Slack workspace admin and new to Claude Tag. A colleague forwarded me Claude's reply saying "This workspace's Claude app installation is out of date." What exactly do I click?**

There are three steps, all run by a Slack workspace admin:

1. Click the **reinstalls the Claude app** link in Claude's reply. You can also open Claude for Slack (https://claude.com/claude-for-slack) and click **Add to Slack**. Don't uninstall first.
2. Approve the consent screen that Slack shows, which lists each permission being added.
3. Run `@Claude connect` again.

You know the reinstall worked when Claude's reply contains a pairing code instead of the out-of-date message. If Slack shows **Unapproved permissions requested** rather than completing step 2, the updated permissions still need an admin's approval.